An IT administrator at a logistics firm maintains a hand-typed spreadsheet of the roles in her company's Anthropic organization, and it keeps falling out of date. She would rather have a small Go program read the roles directly.

The Anthropic Go SDK (anthropic-sdk-go) offers `client.Organization.RBACRoles` for this, where RBAC means role-based access control. It has two reading methods. `List` calls GET /v1/organizations/rbac_roles and returns `*pagination.PageCursor[anthropic.RBACRole]`, a page of roles. `Get` takes one role ID, calls GET /v1/organizations/rbac_roles/{rbac_role_id} and returns a single `*anthropic.RBACRole`.

```go
roles, err := client.Organization.RBACRoles.List(ctx, anthropic.OrganizationRBACRoleListParams{})

role, err := client.Organization.RBACRoles.Get(ctx, rbacRoleID)
```

`List` needs an `anthropic.OrganizationRBACRoleListParams` query value, while `Get` needs only the context and the `rbacRoleID` string.